A regional bike-rental company has finished wiring its fleet-maintenance agents to an internal MCP server (a tool server that agents call), and the identity team wants to switch everything on this afternoon because the Keycloak admin screens look right. The agents run on a self-hosted Claude Managed Agents deployment, which signs workload authorization grants that Keycloak accepts as the authorization server.

The realm needs testing first. Before use, run the tests for accepting grants, and include the tests that belong to the deployment's operator, so the Keycloak administrator and the operator both have work to do. Testing matters here because Keycloak doesn't check a grant's `typ`, `agent_id`, or `resource`. The realm setup makes up for those three checks through a required `platform` claim, one user per agent, and a realm for only one deployment and one MCP server. If a test fails, fix that check and repeat every test.